When Claude Code or Codex is being connected to the Intuit Developer Platform for the first time, or when the login window is missing, a `needs-auth` state appears or browser MCP OAuth is involved, the Intuit Developer plugin in the Claude marketplace has a component listed for those situations. That component, which makes the connection and diagnoses platform-session access, is called `connect-to-intuit-developer-platform`.